**Anthropic's sample reminder text for a silent agent**

Anthropic's sample reminder is a single sentence sent to Claude as a turn-scoped system message, a beta instruction on the Claude API that lasts until the next user message. It makes two requests: give a short status, and carry on with the work. The Python example stores it like this:

```python
REMINDER = (
    "The user hasn't heard from you in a while: "
    "say in a few words what you're doing, then continue."
)
```